**Claude called `view` on a folder, then `create` on a file that's already there. Are those mistakes?**

*Claude API, `text_editor_20250728`. My handler treats both as invalid input.*

Both calls are valid uses of the text editor tool. The `view` command takes `path` and an optional `view_range`, and it returns either file contents or a directory listing, so a folder path should produce a listing. The `create` command takes `path` and `file_text`, and it creates the file or overwrites it with `file_text`:

```json
{"command": "create", "path": "src/config.py", "file_text": "DEBUG = False\n"}
```

When the file already exists, have your handler make a backup before writing. Your code performs these operations, so it also has to resolve `path`, which is untrusted model output, and verify that it remains within the project root first.